One shared constant holds the Claude API version for every service at a farm-equipment dealer, and all of those services run on Amazon Bedrock. An engineer wants to change the constant to `2026-10-21` in a single commit. The new parts-lookup assistant uses a Claude 4.7 model, while the old service-note summarizer still runs on an earlier Claude model.

A single value won't suit both. On Amazon Bedrock, API version `2026-10-21` became available for Claude 4.7 and later models. Applications that use earlier Claude models on Bedrock keep the API version they use today.

The engineer should split the constant by model: the parts-lookup assistant can adopt `2026-10-21`, and the summarizer stays on its present version for as long as it calls a model earlier than Claude 4.7 on Bedrock.